**Handling long-running requests in MCP**

Some requests to a Model Context Protocol (MCP) server take a long time to finish. For these, a server can give the client a durable handle, and the client polls for status and collects the result afterward. This behavior is provided by an optional extension layered on MCP's core protocol, separate from its server and client primitives, and it is called the Tasks extension.